**Bare numbers in the score grid**

*Terse one: custom results page for a Claude API eval hillclimb, separate from `report.html`. Cells are plain text scores. Enough?*

Not quite. Every number on the page should lead to the evidence behind it, by link. For the score grid, make each cell a link to its trace file wherever one exists. For the rounds, show the first line of that round's `change.md`, the file describing the change, along with its diff, so a reader can see what was altered before the score moved. Link only paths that are regular files resolving inside the flow directory, where the hillclimb's files live: no symlinks, `..`, absolute paths or URLs.